**When to use claude-automation-recommender**

The `claude-automation-recommender` skill, from Anthropic's claude-code-setup plugin, states its intended uses in the `description` field of its frontmatter. It is for cases where a user asks for automation recommendations, wants to optimize their Claude Code setup, mentions improving Claude Code workflows, asks how to first set up Claude Code for a project, or wants to know which Claude Code features they should use. The plugin's README offers "recommend automations for this project" as a sample request.